`commonroom_create_object` is the tool that the Common Room prospect skill has Claude use to create the companies and contacts that a seller has approved for saving. Claude passes `prospectorCompanyId` or `prospectorContactId` along with the call. Supplying one of those IDs makes the name, domain, title and firmographics fill in on the record created in Common Room.